**`memory_stores.memories` in Python, Ruby, TypeScript, Go and C#**

The `memories` resource under memory stores (a beta feature of Claude Managed Agents for keeping information across sessions) provides the calls that create, update and retrieve memories. Its spelling depends on the SDK language.

| SDK | Prefix | Create | Update | Retrieve |
|---|---|---|---|---|
| Python, Ruby | `client.beta.memory_stores.memories` | `.create()` | `.update()` | `.retrieve()` |
| TypeScript | `client.beta.memoryStores.memories` | `.create()` | `.update()` | `.retrieve()` |
| Go | `client.Beta.MemoryStores.Memories` | `.New()` | `.Update()` | `.Get()` |
| C# | `client.Beta.MemoryStores.Memories` | `.Create()` | `.Update()` | `.Retrieve()` |

Go is the one language here whose create and retrieve verbs differ from the others.